While auditing a hotel group's concierge services, a consultant finds Claude Opus 4, Claude Opus 4.1 and Claude Sonnet 4 in the configuration, each calling a restaurant-reservation function. She needs to record where each one remains available and what fixed overhead to budget.

All three models are retired, with exceptions. Claude Opus 4 and Claude Sonnet 4 remain on Claude Models on Google Cloud (Google managed). Claude Opus 4.1 remains there and also on Bedrock.

Their overhead is identical. The system prompt that the API adds automatically to enable tool use, when at least one tool is provided, is 313 tokens with `tool_choice` `auto` or `none` and 315 tokens with `any` or `tool`. The 2-token gap barely affects a budget. The reservation tool's definition, calls and results add further tokens beyond these counts.